A PSR-18 `ClientExceptionInterface` thrown by middleware in the Anthropic PHP SDK does not reach the caller as itself. PSR-18 is the HTTP client standard the SDK uses, and middleware is the code you register to run around each HTTP request. The SDK handles such an exception as a connection error, so the calling code sees an `APIConnectionException`. This is one of two departures from the rule that middleware exceptions pass through unchanged; the other is `Anthropic\Core\Exceptions\RetryableException`, which triggers a retry of the attempt.